Turning natural language into complex SQL queries is the subject of a tutorial that applies three methods: prompting techniques, self-improvement and RAG (retrieval-augmented generation). Anthropic publishes it as "Text-to-SQL with Claude" at `capabilities/text_to_sql` in the claude-cookbooks repository on GitHub. A reader works through the notebook `guide.ipynb`, finds example and test files in `data/`, and finds Promptfoo-based evaluation scripts in `evaluation/`.